**Can a self-hosted Claude Managed Agents server use a newer model when it has no access to the provider's model list? I thought we'd be stuck until access was fixed.**

You aren't stuck. With `inference.provider` set to `anthropic` or `bedrock`, the server usually discovers a model newer than its release through the provider's model list, and saving an agent fails with `model is not supported` when it hasn't found the model. Adding a model entry for that model to the server's settings lets the server use it without the list.

Set `effort_default` in the entry, because the model can otherwise inherit an earlier model's default effort level. Restart your servers after the change.